After reading her prep document, an advisor decides she wants to see how concentrated the client's holdings are and what range of wealth the analytics platform simulates over time. Neither is in the first draft. In Anthropic's Claude for Financial Advisors plugin, the `/pre-meeting` template keeps these in a "Further reads" block that is added by revision only if the advisor asks for it and is otherwise omitted entirely.

The block covers four reads: thematic or factor exposure; concentration and flagged issues; peer or model comparison, stating what it compared against and over what window; and wealth projection. The projection shows the platform's percentile bands, both nominal and real, over its horizon. The template describes it as a hypothetical range simulated from forward assumptions, not a forecast or a plan result.